**Q: A colleague wrote `permissionMode: manual` in a Claude Code subagent. Is that even valid? I only know `default` and `plan`.**

It's valid: `manual` is simply an alias for `default`. The `permissionMode` frontmatter field sets a subagent's permission mode, and the complete set of accepted values is `default`, `acceptEdits`, `auto`, `dontAsk`, `bypassPermissions`, `plan`, and `manual`.

```yaml
---
name: code-reviewer
description: Reviews code for quality and best practices
permissionMode: manual
---
```

One exception matters. If the subagent comes from an installed plugin, Claude Code ignores `permissionMode` for security reasons. To make the field take effect for such an agent, copy its file into `.claude/agents/` or `~/.claude/agents/`.